# Self-test: allowed or not allowed?

Each item describes an action during eval hill-climbing, the loop that improves a Claude-powered app against a fixed eval split into train cases and held-out test cases. The outer session drives the loop, and an analyzer subagent proposes changes. Decide whether the action is allowed, then read the answer.

**1. The outer session opens a failing transcript to check a hunch about what to change.**
Not allowed. For choosing changes the outer session looks at scores only. Transcripts belong to the analyzer, which sees train data and nothing else. This division is what guarantees that held-out test content cannot leak into a proposal.

**2. The analyzer is given the path to `traces/` to save effort.**
Not allowed. The runner writes a trace for every case, test cases included. List the previous round's exact `vN/traces/<id>_rep<k>.json` paths whose id is in `_state.json.train_ids`, or copy those files to a scratch directory, and tell the analyzer to read nothing else under `traces/`.

**3. The user asks for a particular fix, and the round proceeds without an analyzer.**
Allowed. When the change is already clear, whether the user named it or the last round's result points straight at it, `vN/change.md` is written directly.

**4. A case looks badly worded, so the session drops it from the eval mid-loop.**
Not allowed without asking. Changing the eval set means going back to the user first.

**5. The budget is nearly spent, and the session raises it to fit one more round.**
Not allowed without asking. The budget falls under the same rule as the eval set, and that rule holds in every round, as does the train-only limit on reading transcripts.